An analyst reviewing vendors distrusts a single showcase result and wants to know whether a consultancy's gains repeated with other clients.

Caylent, a cloud consultancy on AWS, reported results beyond Arborgold, the flagship engagement for its Claude-based delivery system, Caylent Accelerate. Across four additional customer engagements it completed database migrations 58% to 82% faster. The 58% case was a global enterprise SaaS customer that also eliminated $600,000 in annual licensing. The 82% case was a software asset management company whose 257 Oracle objects took about 268 hours against roughly 1,486 scoped. A healthcare IT provider's migration ran 73% faster, and a data services firm's ran 75.7% faster.

Caylent also reported gains in cloud operations. In Accelerate for Agentic Cloud Operations, its managed services offering, Claude on Amazon Bedrock AgentCore expedited 70% of remediation work and cut mean time to resolution by 40%.